A university lab coordinator who is an Owner of a Claude Enterprise organization wants research engineers to have coding tools while visiting students get a shorter list. The built-in User and Admin roles don't draw that line.

A custom role does. Owners, Primary Owners, and custom roles with the Identity & Access permission set to "Can manage" can create one:

1. Go to Organization settings > Roles and click "Add role."
2. Enter a name, such as "Developer," "Standard Access," or "Restricted."
3. Select the groups to assign to the role.
4. Toggle capabilities, or choose "All capabilities" or "All generally available."
5. Configure permissions, connectors, and models.
6. Click "Save role."

She makes "Developer" for the engineers' group and "Restricted" for the students' group. Custom roles only affect members whose role is set to "Custom," so she also sets those members to that role.